A sales CRM add-on exposes its internal helpers to Claude under labels such as `fn1` and `do_task`, with inputs that carry only a type. A new engineer reviewing the definitions cannot tell what any of them do. The recommended practice for user-defined tools in the Claude API covers both gaps: give every tool a clear, descriptive name, and write a description for each property in `input_schema`, the JSON Schema of the tool's inputs.

Names such as `get_weather`, `search_database` and `send_email` state the action plainly. The CRM's mail helper becomes:

```json
{
  "name": "send_email",
  "description": "Call this when the user asks to email a contact",
  "input_schema": {
    "type": "object",
    "properties": {
      "to": {"type": "string", "description": "Recipient email address"},
      "body": {"type": "string", "description": "Text of the message"}
    },
    "required": ["to", "body"]
  }
}
```

Both `to` and `body` now explain what value belongs there.